Diego's team switched on usage reporting for Claude Code from a file committed to their repository. After an upgrade, the switch stopped working.

From Claude Code v2.1.282, the `env` block of project settings (`.claude/settings.json`) and local settings (`.claude/settings.local.json`) can't set the OpenTelemetry variables that turn telemetry on or choose what it captures: `CLAUDE_CODE_ENABLE_TELEMETRY`, the enhanced telemetry beta pair `CLAUDE_CODE_ENHANCED_TELEMETRY_BETA` and `ENABLE_ENHANCED_TELEMETRY_BETA`, `OTEL_LOG_USER_PROMPTS`, `OTEL_LOG_ASSISTANT_RESPONSES`, `OTEL_LOG_TOOL_CONTENT`, `OTEL_LOG_TOOL_DETAILS`, and `OTEL_RESOURCE_INCLUDE_HOST`, which adds the machine's name and ID. Diego moves them to the shell, user settings, or managed settings.

Among these, only an off value such as `0` for `OTEL_LOG_USER_PROMPTS`, `OTEL_LOG_TOOL_CONTENT`, or `OTEL_LOG_TOOL_DETAILS` still applies from the repository:

```json
{
  "env": {
    "OTEL_LOG_TOOL_DETAILS": "0"
  }
}
```